Viewing files beyond the types that Claude understands directly is possible through a second route. Claude's direct list includes Word, PDF, Excel, PowerPoint, image, data, notebook and code formats, and for additional files Anthropic's Claude product overview page points users to Connectors, the feature that ties Claude to other tools, databases and applications.